A cloud administrator reviewing a sandbox account finds a container image repository that nobody claims, created on the day an intern's first deployment failed. The intern was deploying the Long-Horizon Coding Agent demo from the archived repository anthropics/riv2025-long-horizon-coding-agent-demo, and its LEARNINGS.md records the same sequence. The demo's CDK stack attaches policies to the AgentCore execution role, an IAM role whose name is passed in with:

```
-c agentCoreRoleName=<ROLE_NAME>
```

On a fresh AWS account that role does not exist yet, so there is nothing to attach the policies to. In the recorded deployment, the first deploy failed for this reason, and its rollback left an orphaned ECR repository behind. The notes direct the deployer to delete that repository manually in the AWS console and then deploy in two passes.